A salon booking agent has tools that reserve chairs, cancel appointments and text customers. To see whether it could run more cheaply with less reasoning, the developer plans to replay last week's real conversations several times against the live system.

Each replay would execute those tools again. An effort sweep on the Claude API reruns sample requests at different values of `output_config.effort`, and it needs a side-effect gate whenever tools mutate real state. She has two ways through it: point the replay at a scratch environment, such as a copy of the calendar, or stub the mutating tools first so they change nothing. If neither is possible, she sweeps only the requests that are safe to replay, such as availability lookups, and says so in her report. A sweep is never worth a production mutation.